Hookify rules, the markdown files used by the hookify plugin in anthropics/claude-plugins-official, all live in the `.claude/` directory. Each file follows one naming scheme, with a descriptive name in the middle:

```
.claude/hookify.{descriptive-name}.local.md
```

The plugin's writing-hookify-rules skill also says to add an entry for these files to `.gitignore`:

```
.claude/*.local.md
```